**Finish setup and Test setup in the Claude Console**

**Finish setup** appears beside a customer's bucket in the Claude Console, and you click it first if you closed the **Connect storage** dialog box. From there, click **Test setup**, but only after the customer confirms that they ran the setup for their Enterprise Frontier Safeguards (EFS) bucket. With Google Cloud Storage, wait 10 minutes before testing so that the grants take effect. Until the test passes, you can't select the bucket for a workspace.